"monthly spend limit for this repository is used up" is one of the phrases in the "⚠️ Code review skipped" comment that Claude posts when Claude Code's Code Review feature skips a pull request for budget. It refers to the repository's own monthly spend limit, which has too little left for another review. Ask an Owner to raise that limit, or wait for spend to reset on the first of the month (UTC).